**Two kinds of Claude artifact compared**

The Claude Code team finds that the artifacts Claude makes for it, such as documents and dashboards, typically belong to one of two groups. Ephemeral ones are briefly useful, unmaintained, and set aside as time passes. Living ones keep their value, get frequent maintenance or a live data connection, and are opened often. The team makes plenty of both and compares them on six points.

| | Ephemeral | Living |
|---|---|---|
| Job | Supports one moment, like a meeting or review | Supports ongoing work, like a project or a product launch |
| Who opens it | You and a few others, for that point in time | Someone comes back on an ongoing basis, even if only you |
| Data | A snapshot | Live through Claude Data or refreshed by a routine, with the last refresh time shown |
| Upkeep | None | A named owner, or a routine |
| Ends when | Someone has acted on it | The initiative it supported ends |
| Examples | Meeting brief or page, rollout timeline, review brief, mockup | Program or project tracker, standing dashboard, reference page |

A routine is a task that Claude runs on a schedule. The columns describe typical cases, and the team notes that an artifact can start in one and drift into the other.

The team's own tracker shows the living column in practice. When people discuss where a project or program stands, they point to its tracker, cite action items by number, and link back to it in every weekly recap. Routines in Claude Tag handle the updates, and the team logs each change, which gives it a history of how things shift over time.